**Do page tokens for the Compliance API local session list expire? I figured a stale one would throw an error and I'd just restart.**

A stale token won't warn you, because older cursors are still accepted. When you walk `GET /v1/compliance/apps/sessions/local` (Claude Enterprise sessions run on users' machines) by passing `next_page` back as `page`, complete the walk within 24 hours of starting it.

An older cursor is re-evaluated against the current retention boundary. As a result, sessions whose oldest retained activity is about to age out of the retention period can be skipped. Record when each walk began and check the 24-hour window in your own code; the `created_at` filters can split a large job into shorter walks.